**First day with Claude skills and I don't have any skill ID yet. Is there anything in the Skills API I can actually call?**

Yes, two of the eight operations in the Claude Platform Skills API have no parameter in their path:

```
POST /v1/skills
GET  /v1/skills
```

The `POST` is Create Skill and the `GET` is List Skills. Start with one of those, depending on whether you want to make a skill or see which skills exist.

The remaining six all include `{id}`, the skill's ID, in the path: Get Skill, Delete Skill, Create Version, List Versions, Get Version and Delete Version. You can't build those URLs until you have an ID such as `skill_abc123`.